Suppose an engineer has an application sending requests to Claude through Amazon Bedrock's `InvokeModel` API on the `bedrock-runtime` endpoint and is asked to estimate its cost. AWS offers that engineer a pair of references. On the documentation host, https://docs.aws.amazon.com/bedrock/latest/userguide/bedrock-pricing.html holds AWS's pricing documentation, called the Bedrock pricing guide. On the main AWS website, https://aws.amazon.com/bedrock/pricing/ covers Bedrock pricing and is known as the Amazon Bedrock pricing page.